**Retrieval tool versus cached system prompt**

A retrieval tool and a cached system prompt are two places to put reference material on the Claude API. The retrieval tool returns a piece of the material when Claude asks for it, at the price of a tool turn. The cached system prompt carries all of the material in each request, with prompt caching making the repeated tokens cheap. Which one costs less depends on how often the material is used. If most calls consult it anyway, the cached system prompt is cheaper. Retrieval comes out ahead when the reference context is both large and rarely hit.